**No "Standard data retention" choice on the page**

An admin enabling 30-day retention for a workspace opens the Claude Console Data retention page and finds no option called **Standard data retention**. The option may be present under another name, as it is in some organizations, such as those approved for Enterprise Frontier Safeguards. Once it has been saved and the terms accepted, a page reload verifies the result: if the workspace shows it selected, requests from there to Covered Models (models requiring 30-day retention, like Claude Fable 5.2) go through. The label to look for is **Anthropic managed**.